**Q: Claude already uses our RSA key in Azure Key Vault. Since AES is the recommendation, can I just add an AES version to that key to upgrade it?**

Don't do that. If an RSA key is already in use for Claude customer-managed encryption keys (CMEK), adding an AES version to it is the thing to avoid. Moving an existing key to AES isn't currently supported. Anthropic's strong recommendation of 256-bit AES applies to new keys, and RSA keys of 3072 bits or larger remain supported.

Watch for doing this by accident. Running `az keyvault key create` with a name that already exists in the vault adds a new version to that key, so an AES create command should never reuse your RSA key's name.